**Q: Our logging middleware truncates every string over a set length before saving a conversation, and we replay the saved copy to the Claude API on the next turn. Any danger once web search is involved?**

Yes, that will break the replay. Each web search result includes an `encrypted_content` string, and on later requests the API decrypts it to restore the search results in Claude's context. If the field is modified, which includes truncation, or missing, the request fails with a 400 validation error.

Replay from an untouched copy: send the assistant's content blocks back exactly as you received them, with every result's `encrypted_content` intact. Truncate only a separate copy that is never sent back to the API.